One parser can handle both the response to adding a Claude Enterprise group member and the entries in a group's member list, because the Admin API uses the same shape for each. The record names the group (`rbac_group_id`), names the person (`user_id` and `email`) and includes a `created_at` timestamp. Adding a member yields one record, while listing yields a series that starts with the oldest. The `type` value on every such record is `rbac_group_member`.